**Q: My Claude agent is fine for the first few turns, but I'm worried about long runs filling up what Claude can see and getting expensive. What should I be learning about?**

Look into context-management patterns. The context window bounds what Claude can see, and on the Claude Platform these patterns keep a long-running agent inside that window. They also address cost, keeping the agent affordable over many turns, including past turn ten. The Claude Academy course Claude Platform 101 teaches four context-management patterns in its middle part, together with built-in tools, Skills and MCP servers.